Sending the next request is what triggers a server-side call that the Claude API left unrun. You might be re-sending paused content after `stop_reason: "pause_turn"`, or returning `tool_result` blocks for your own tools after `stop_reason: "tool_use"`. Either way, the API begins by executing the outstanding call before Claude carries on, provided the tool is still in the request's `tools` array. The outstanding call is the `server_tool_use` block, for example one that names `web_fetch`.